A warehouse inventory assistant built on the Claude API is being moved to Amazon Bedrock. Its dashboard tracks how often repeated prompts are reused, and the engineer wants to know whether the length thresholds and monitoring code carry over.

The feature involved is prompt caching, which stores a prompt prefix only when it reaches a per-model minimum, such as 1024 tokens for Claude Sonnet 4.6. These minimums apply on every platform where a given model is available.

Bedrock comes with an extra step. Anthropic points Bedrock users to AWS's own prompt caching documentation for three things: per-model minimums, failure behavior and usage-field names. On the Claude API, a too-short prefix produces no error and reports `cache_creation_input_tokens: 0`. The engineer should confirm in AWS's documentation how Bedrock handles that case and which fields the dashboard needs to read.